**Q: So our first attempt at installing a Claude Enterprise MCP tunnel fell over, we added the company's forward proxy, reran setup, and it finally passed. Am I finished?**

Three things remain, in this order.

First, get any setup token revoked immediately, since whoever holds it can add or revoke a certificate authority (CA) on the tunnel until it is revoked or expires. An Owner does this under **Setup tokens** on the tunnel's page. Check the tunnel's CAs at the same time.

Second, complete the install or procedure that failed, and then the remainder of the repair you were following.

Third, run the tunnel client's `doctor` command to confirm that the client reaches Anthropic through the forward proxy and isn't connecting directly.